**Location of `claude_desktop_config.json`**

`claude_desktop_config.json` is the file in which Claude for Desktop's Model Context Protocol (MCP) servers are configured. Its path depends on the operating system:

- macOS: `~/Library/Application Support/Claude/claude_desktop_config.json`
- Linux: `~/.config/Claude/claude_desktop_config.json`
- Windows: `$env:AppData\Claude\claude_desktop_config.json`

The file may not exist yet, in which case it has to be created at that path. It is edited in a text editor such as VS Code.